# A conversation about where the tools should run

Priya and Tom are adding a second Claude Managed Agent, one that tests firmware builds. In Managed Agents, the environment is the config for the sandbox in which an agent's tools execute.

**Tom:** We already have an environment for the docs agent. Do I have to create another?

**Priya:** Not automatically. Environments are shared across agents, so checking for a reusable one comes first. What does this agent need?

**Tom:** Our in-house emulator binary.

**Priya:** The cloud container won't have that, so ours doesn't fit. That's one of three signals for a `self_hosted` environment, where the tools run on our own worker: the job needs binaries or data the cloud container lacks, the tools must run on our own infrastructure, or secrets can't leave that infrastructure. With none of those, `cloud` is the choice.

**Tom:** We're on Claude Platform on AWS. Does that change the worker setup?

**Priya:** In two ways. The self-hosted worker there authenticates with IAM, not with an environment key. And sessions there can't attach memory stores, so don't design the agent around one.

**Tom:** While we're here, I looked at the docs agent's `cloud` environment and nobody ever set its networking.

**Priya:** Fix that. Networking should always be set explicitly instead of inherited from the API default. Use `limited` and allow only what the job needs.

**Tom:** Wouldn't `unrestricted` be less work?

**Priya:** It's meant for agents that have to reach hosts you can't list in advance. We can name every host the docs agent talks to, so `limited` is the right setting.